`medium` or `high`: which level applies when a Claude API request from the Ruby SDK sets no effort? That depends on the model. Claude Opus 5 defaults to `high`, while Claude Opus 5.5, Claude Opus 5.6 and Claude Sonnet 5.6 default to `medium`. On those three always-thinking models, a developer who wants deeper or shallower thinking than the default changes it through `output_config.effort`.